**Q: Which header for Managed Agents cloud environments?**

The required beta header is `managed-agents-2026-04-01`. Claude Managed Agents is in beta, and that header value is what you need in order to use its cloud environments, the `type: cloud` configurations that define the sandbox where an agent runs. The header is named for Managed Agents as a whole, and it's the only one listed as required for cloud environments.

In the Python SDK, the environment calls sit under `client.beta`. This one creates a cloud environment with `limited` networking and package managers allowed:

```python
environment = client.beta.environments.create(
    name="python-dev",
    config={
        "type": "cloud",
        "networking": {"type": "limited", "allow_package_managers": True},
    },
)
```